When a user's network quality changes, a Zoom Meeting SDK app hears about it through `onUserNetworkStatusChanged(MeetingComponentType type, ConnectionQuality level, unsigned int userId, bool uplink)`. Meeting statistics warnings, network issues among them, arrive through `onMeetingStatisticsWarningNotification(StatisticsWarningType type)`. Just before a meeting starts, its parameters are passed to `onMeetingParameterNotification(const MeetingParameter* meeting_param)`. The partner-built Zoom plugin's guide lists all three under the IMeetingServiceEvent interface.